**Q: These devices have never had Claude Code managed settings. What should a `managed-settings.json` for the proxy look like?**

For the agent in Claude Desktop on 3P (the Claude Code engine), put the proxy variables in the `env` block:

```json
{
  "env": {
    "HTTPS_PROXY": "http://proxy.example.com:8080",
    "NO_PROXY": "localhost,127.0.0.1,::1,.example.corp"
  },
  "parentSettingsBehavior": "merge"
}
```

Because these are the device's first managed settings, include the `parentSettingsBehavior` key. Without it, the settings can replace Claude Desktop's policy, including the sandbox. On a device that already has managed settings the advice differs: leave that key as it is. The proxy values take precedence over those the app supplies in Claude Desktop 1.44121.1 or later.